**`/demand-draft`: declining the matter offer**

In the litigation-legal plugin of Anthropic's claude-for-legal repository, `/demand-draft` offers to create a tracked matter once a demand letter is drafted. If the user declines, the skill tells Claude to update the demand intake to `status: drafted`. The status changes to `sent` later, when the user confirms that the letter went out. The record then stays only in this directory:

```
~/.claude/plugins/config/claude-for-legal/litigation-legal/demand-letters/
```